`messages.create`, called on an `anthropic.Anthropic()` client, is how the Anthropic Python SDK issues a basic Claude API request. The example passes three arguments: `model` set to `claude-opus-5-6`, `max_tokens` set to 16000, and `messages`, a list holding one dictionary with a `role` of `user` and the question as its `content`.

```python
import anthropic

client = anthropic.Anthropic()
response = client.messages.create(
    model="claude-opus-5-6",
    max_tokens=16000,
    messages=[
        {"role": "user", "content": "What is the capital of France?"}
    ]
)
```